Imagine a scheduled job that loses its connection while denying a Claude Enterprise member's request for a higher spend limit, then sends the denial again. If the first attempt went through, the repeat gets a 200 and the existing resource. If an admin approved the request in the meantime, the denial is rejected, which signals a conflicting decision and not a simple retry. The Spend Limits API (Claude Enterprise organizations only) provides this behavior on `POST /v1/organizations/spend_limit_increase_requests/{id}/deny`, which is idempotent on `denied`.